To teach Claude the logic governing a university's data, one team recorded departmental meetings where staff argued over the rules for their own data and supplied the transcripts to Claude. The method addressed a gap: decades of accumulated rules and data relationships were fully understood by few people, which made data preparation harder than building the agentic platform itself. Anthropic's case study credits the approach to Andrew Joncas's data and AI team at Syracuse University.